# Briefing: survey numbers under the synthesize-research skill

**Subject.** This briefing covers how the synthesize-research skill, from Anthropic's product-management plugin (repository anthropics/knowledge-work-plugins), handles quantitative survey data.

**The five checks.** The skill examines response rate first, asking how representative the sample is, since low rates may introduce bias. It then looks at distribution, and at segmentation, breaking results down by user segment because aggregates can mask important differences. Statistical significance comes next: with small samples, be cautious about conclusions drawn from small differences. Last is benchmark comparison, setting scores against industry benchmarks or previous surveys.

**Why distribution matters.** The skill wants the shape of the responses examined, not just the average. A bimodal distribution, with lots of 1s and 5s, tells a different story than a normal distribution, with lots of 3s. A 3.5 average is ambiguous in just this way. It could mean that everyone is lukewarm, or that half love it and half hate it.

**The five mistakes.** The skill names these errors as common:

- Averages get reported without their distributions.
- Non-response bias is ignored, although the people who did not answer may be systematically different from those who did.
- Small differences are over-interpreted. The skill's example is that a 0.1 point change in NPS (Net Promoter Score) is "noise, not signal."
- Likert scales, the ordered agreement options on a survey item, are treated as interval data with equal steps. The gap between "Strongly Agree" and "Agree" is not necessarily the same as the gap between "Agree" and "Neutral."
- Correlation is confused with causation in cross-tabulations, the tables that break one question's answers down by another's.